In a museum's audio-guide app, Claude calls an archive search that returns long catalogue entries. The developer wants to trim them and mark them for reuse on later turns, and is considering dropping the SDK's automatic loop to get at the output.

The tool runner, a beta helper in the Claude API SDKs that executes tools for Claude, lets tool results be modified before they are sent back, in SDKs that support it. Two uses fit here: transforming the output, and adding metadata such as `cache_control`, which enables prompt caching on tool results.

Support depends on the language. Python gets results from `runner.generate_tool_call_response()` and TypeScript from `runner.generateToolResponse()`. C# does not currently support modification. Go has no hook for the outer `tool_result` block, though a handler can set `cache_control` on the inner content blocks that it returns.